**Q: Claude Academy is only Claude product training, isn't it?**

That covers just part of it. Claude Academy, Anthropic's AI education offering, does teach how to use Claude, but it also includes product- and model-agnostic learning, meaning material that isn't tied to a particular product or model. Anthropic said in its August 20, 2026 post that all Claude Academy materials are designed to be broadly accessible, giving people access to the most current information on how to work with AI and how AI works. The company describes the agnostic material as a way to democratize key information about a technology that will have a wide-ranging impact on the world.